A support lead at a drone-parts store was given `s3:GetObject` on the team's bucket, yet he can't browse the folders or open the encrypted files that Anthropic writes there.

One permission isn't enough. Reading Transcripts and Safety Cases from an Amazon S3 bucket used as customer-owned storage under Enterprise Frontier Safeguards (EFS, in beta) takes three, added to the user's own IAM policy:

1. `s3:GetObject` under `transcripts/`, `review-cases/`, `review-responses/`, `review-summaries/`, and `review-notices/`.
2. `s3:ListBucket` on the bucket, with an `s3:prefix` condition that limits it to those prefixes.
3. `kms:Decrypt` on the key.

If he later needs a file's earlier versions, also allow `s3:GetObjectVersion` and `s3:ListBucketVersions`, limited in the same way. No other prefix should get S3 access.